A seventh-grade science teacher has just worked out a lesson on cell structure with Claude and wants it kept in the MagicSchool account where her other materials live. The tool for this is the MagicSchool Connector, listed on the Claude marketplace as MagicSchool AI. It lets educators save teaching content from Claude directly into their MagicSchool Resource Library.

One condition comes first. The connector works when the teacher's organization has enabled it, and the organization controls whether it is available at all. If her organization has not enabled it, she cannot use it to import anything. Once it is enabled, she can write to Claude, "Save this lesson plan to my MagicSchool Resource Library," and the lesson is saved in that library.